Building the foundation, running early pilots and being ready to scale are the three stages for which a life sciences organization can receive tailored insights and next steps from Anthropic. Which advice it gets depends on its AI adoption score, which comes from answering nine questions on topics such as regulatory readiness, data infrastructure and executive commitment. Those nine questions make up the AI Adoption Assessment on the Life sciences AI adoption index page.